Claude gives more relevant contract negotiation advice when the user details their situation. Three pieces of information are worth explaining: what makes the user valuable to the vendor, whether the deal is urgent, and what other options the user has. The more specific these details are, the more useful Claude's recommendations become, and the advice fits the actual circumstances instead of being generic guidance.